**The short screen in idea-generation**

The short screen in the idea-generation skill of anthropics/financial-services searches for short candidates, stocks an investor would bet against. Its seven signals are declining revenue or decelerating growth, margin compression, receivables or inventory rising relative to sales, insider selling, a valuation premium to peers without justification, high short interest combined with deteriorating fundamentals, and accounting red flags such as auditor changes or restatements.